The data commons that Pacific Community Ventures (PCV) launched in June 2026 is a shared pool of lending data from community development financial institutions (CDFIs) across the country. PCV invited CDFIs to contribute de-identified historical data so that the commons would reach adequate data volume. According to Chief Data Officer Sachi Shenoy, PCV then plans to train a much larger predictive financial model on the amalgamation of those data sets.